An energy-forecasting vendor serves utilities through Claude Models on Google Cloud (Google managed) and is weighing Amazon Bedrock and Microsoft Foundry too. Two of its clients have Anthropic's approval for zero data retention (ZDR); the rest don't. The architect wants to know how to give it to those two without touching anyone else.

On all three cloud platforms, ZDR can cover a whole account, project, or subscription. Turning it on where mixed traffic runs could therefore reach end customers who aren't approved, so the vendor asks its Anthropic account team how to send the approved traffic.

For Claude Models on Google Cloud (Google managed), one rule is explicit: keep ZDR off the project that serves end customers who aren't approved. The conversation with the account team should start before the vendor accepts the Platform Zero Data Retention terms.